**What exactly is a "hook" when people talk about Claude Code mods? I'm writing my first one.**

In a Claude Code mod, a hook is an event handler: a function that Claude Code runs when a named event happens. Events include tool calls, submitted prompts, model requests, and the start or end of a session. You register a hook by calling `on(eventName, handler)`, giving the event's name and the function to run.

This JavaScript hook runs on the `tool.call` event and passes the event along unchanged:

```javascript
on('tool.call', async ($, e, next) => {
  return next(e)
})
```

Here `$` is the mods API, `e` is the event, and `next` is the next handler. The mod type declarations list every event and its exact fields.